**`plugins().shares()` (Anthropic Rust SDK, beta)**

`client.beta().organization().plugins().shares()` is a beta resource in the Anthropic Rust SDK with exactly one method, `list(ShareListParams)`. That method reads the shares of one organization plugin by calling `GET /v1/organizations/plugins/{plugin_id}/shares`. Awaiting the call returns `Page<BetaPluginShare>`, a page whose items are `BetaPluginShare` values. The resource has no method for creating, updating or deleting a share.

```rust
// params: ShareListParams; returns Page<BetaPluginShare>
client.beta().organization().plugins().shares().list(params).await
```